A game studio's dialogue-writing session pauses as though it had run out of money. The developer tries raising the limit to a far larger figure, and the update is refused.

One possible cause in Claude Managed Agents (beta) is that the budgeted session's usage has come to include a model with no list price. A session budget measures spend at public list rates, so once unpriced usage appears, it can no longer measure the session. The session can then pause with a `stop_reason` of `budget_reached`, and changing the budget is rejected.

Removing the budget is what resumes the session. In the Python SDK:

```python
unbudgeted_session = client.beta.sessions.update(session.id, budget=None)
```

The developer should know the cost of this step first. Removal on a session is one-way, so this session cannot be given a new budget afterward.